The quick decision matrix in the Zoom plugin's OAuth flows guide maps a developer's scenario to a Zoom OAuth flow and its grant type, the value sent as `grant_type` in a token request. Backend automation on your own account maps to Server-to-Server (S2S) OAuth, with grant type `account_credentials`. A SaaS app for other Zoom users maps to User OAuth, with grant type `authorization_code`. The Zoom plugin is a partner-built Claude plugin in anthropics/knowledge-work-plugins.